**Q: My understanding is that in Claude Code a parent agent can steer its subagents, but it can't approve things on my behalf just by messaging them. Do I have that right?**

You do. Since Claude Code 2.1.198, a subagent treats messages from the agent that launched it as normal task direction, so the launching agent can guide its work. The changelog draws the limit in the same entry: "an agent's message is still never treated as the user's approval". Direction and approval are therefore separate things. A launching agent can tell a subagent what to work on, but its message does not stand in for your consent.